**Q: Our plugin runs in the user tier but its id is in managed `enabledPlugins`. So Claude Code's sec-default mod should let its `tool.list` hook add tools freely, yes?**

No. The `enabledPlugins` id earns no exception at `tool.list`, because the answer does not say which hook added an entry.

sec-default, Claude Code's security default for organizations, drops a tool that a `user`-tier hook adds wherever its `tool.register` rule would refuse that plugin a tool. That happens while managed settings hold `allowedMcpServers`, or when the tool's whole name, compared fold to fold (lower-cased, with runs of `-` and `_` treated as one `_`), reads as a tool of a server or plugin the organization delivers.